# Decision guide: Claude Tag or the Slack connector

Claude works with Slack in two ways, and the choice depends on where people want to talk to Claude.

**The team wants Claude inside Slack.** Choose Claude Tag. An admin sets it up once for the whole team, and it gives that team a single Claude identity in the Slack workspace. Claude Tag is the current product for Claude in Slack, and setting it up is what makes Claude answer there. It is available on Team and Enterprise plans.

**People work in claude.ai and want Slack as context.** Choose the Slack connector. With it turned on, Claude in claude.ai can search the workspace's channels, direct messages, and files to answer questions. The connector is also available on Team and Enterprise plans, and it has a prerequisite: the Claude app in Slack must be installed in the workspace before the connector is enabled.

**Someone wants to link a personal Claude account and chat with @Claude.** That describes the earlier per-user Claude in Slack app, which is retired. If no organization has connected the workspace to Claude Tag, mentioning or messaging @Claude returns a reply saying that the workspace isn't set up for Claude Tag.

**An individual uses Claude alone on a Pro, Max, or Ultra plan.** The place to look is Projects in Claude Code.

| Need | Option | Where you talk to Claude | Plans |
|---|---|---|---|
| One Claude identity for the team | Claude Tag | Slack | Team, Enterprise |
| Answers drawn from Slack channels, direct messages, and files | Slack connector | claude.ai | Team, Enterprise |